**Worked example: caching a 100,000-token prompt on Claude Sonnet 5.6**

*What do the 5-minute and 1-hour cache options cost me in real money for a 100k-token prompt?*

Prompt caching on Claude Sonnet 5.6 has three rates, quoted per million tokens (MTok). A 5-minute cache write costs $2.50 / MTok, a 1-hour cache write costs $4 / MTok, and a cache read costs $0.10 / MTok.

For 100,000 tokens, writing to the 5-minute cache costs $0.25, writing to the 1-hour cache costs $0.40, and each read costs $0.01. The same tokens at the base input price of $2 / MTok cost $0.20.

The read rate is 5% of this model's base input price. That percentage differs by model, so check it again before reusing it for another one.